**Q: I've got a few hundred candidates and one GPU. I'm guessing the refolding stage will eat most of my time in binder-gauntlet and that I shouldn't run every predictor on everything. True?**

True on both counts. Complex re-prediction, step 3 in the binder-gauntlet step catalogue from Anthropic's life-sciences repository, costs of the order of 10–60 seconds per complex per seed, so it dominates the run.

The catalogue advises a cheap screen first: one fast predictor, one seed, the whole batch. Extra seeds and the slower predictors are then spent only on the candidates that survive. Plan for memory too, because the alignment-based and diffusion-based predictors are the ones that need the larger GPU cards and more host memory.